# Setting up the ant CLI with an API key

The `ant` command-line tool for the Claude API can authenticate with an API key. Create a key in the Claude Console at https://platform.claude.com/keys/api-keys, then place it in the `ANTHROPIC_API_KEY` environment variable, which the CLI reads.

**1. Save the key so that new shells have it.** On zsh:

```bash
echo 'export ANTHROPIC_API_KEY=sk-ant-api03-...' >> ~/.zshrc
source ~/.zshrc
```

On bash, the startup file is different:

```bash
echo 'export ANTHROPIC_API_KEY=sk-ant-api03-...' >> ~/.bashrc
source ~/.bashrc
```

On Windows, use `setx`, and then open a new terminal so that the change takes effect:

```powershell
setx ANTHROPIC_API_KEY "sk-ant-api03-..."
```

**2. Name a workspace if the key is scoped to the organization.** With a personal or service account key scoped to the organization, you specify the workspace that the command runs in. Either set `ANTHROPIC_WORKSPACE_ID`, which `ant` picks up automatically, or pass the `--workspace-id` flag. In both places the value has to be an ID of the form `wrkspc_...`.

```bash
ant messages create \
  --workspace-id wrkspc_01... \
  --model claude-opus-5-6 \
  --max-tokens 1024 \
  --message '{role: user, content: "Hello, Claude"}'
```

**3. Use per-run overrides when needed.** A different key can be supplied for one run without editing any startup file: add `--api-key-stdin` and pipe the key to the command. Sending requests to another API host takes either the `ANTHROPIC_BASE_URL` environment variable or the `--base-url` flag.